**Timeline: raising a goal and coming back in /math-proof:siege**

/math-proof:siege is the multi-agent skill of Anthropic's math-proof plugin for Claude Code. Its judge sub-agent keeps a numbered ledger in `DIR/ledger.md` (DIR is the run directory), where [GOAL] tags the headline claim and [AUDIT] tags a certification from a verify query. This sequence follows a raise that fails.

**The raise.** With the goal proved, the judge adopts a stronger statement as an OPEN [GOAL] line. It rewrites `DIR/notes.md` and replies in under 150 words, then adds one sentence outside that limit, including the full path of the answer files that hold the proof:

```
Goal change: raised — entry N, proved in DIR/roundK_qJ.answer.md (certified by M verify queries so far), is …; the goal is now …
```

**The stall.** The first two waves of queries aimed at the raised goal bring no proof and no new route to one.

**The check.** Before relying on the earlier result to conclude, the judge reads its answer file, because the running summary may have dropped or inverted what it said.

**The return.** The judge re-states the old goal as "PROVED: [GOAL] …", citing its earlier entry as "entry N" or "#N", after any other [GOAL] line in the block. If the ledger ends at entry 23 and this is the block's second line, it is entry 25. An [AUDIT] line below it names the verify query's locator and cites entry 25. One suffices because the earlier entry was cited; otherwise two from separate queries are required. The reply again carries a "Goal change:" sentence with the old and new goal, the entry number and the count of certifying queries.

**The write-up.** Further results never adopted as the goal stay ordinary PROVED or OPEN lines and belong under "Other routes" in the proof.